**Body shape for sending a plain user message to a Managed Agents session?**

With the beta Send Events endpoint of Claude Managed Agents (`POST /v1/sessions/{session_id}/events`), you wrap a `user.message` event in a top-level `events` array. The text itself sits in the event's `content` array as a text block:

```json
{
  "events": [
    {
      "content": [
        {
          "text": "Where is my order #1234?",
          "type": "text"
        }
      ],
      "type": "user.message"
    }
  ]
}
```

Two different `type` fields appear here, and they do separate jobs. The outer one, `"user.message"`, says what kind of event this is. The inner one, `"text"`, labels the content block holding the words. Both `events` and `content` are arrays, even when you send a single message made of a single block.